**Q: Why a Symbol rather than a class for inline tables in the toml port?**

That choice is amendment A1, made post-inventory, in the run1-toml rulebook of anthropics/code-migration-kit-with-claude-code. The `InlineTableDict` sentinel in toml 0.10.2's decoder.py relies on dynamic multiple inheritance, which TypeScript cannot express. A1 mapped it to a Symbol brand, a tag set on the plain object:

```ts
const INLINE_TABLE = Symbol('toml.inline_table')
```

`isInlineTable()` checks for the brand. A class was rejected because the value must satisfy both `isTable()` and the rule that maps Python dicts to plain objects. The gap surfaced as an UNKNOWN inventory row at encoder.py:227 and was confirmed by skeptic review.